**Is "Policy for new workspaces" just a set of suggestions that an admin can override at creation time?**

It's enforced. When a request to create a Claude Platform workspace breaks your organization's **Policy for new workspaces**, Anthropic refuses that request. Despite the name, the same holds for a request to change a workspace: if it breaks the policy, it's refused. For example, if the policy names a specific bucket, a request to create a workspace with a different bucket conflicts with it.

The policy is an optional part of Enterprise Frontier Safeguards (EFS), which is in beta. Saving it doesn't change existing workspaces by itself. To adjust what it requires, select **Organization** on the Data retention page in the Claude Console.